The Anthropic Terraform provider, in beta, doesn't create Managed Agents sessions. Sessions are started by the application, or by a deployment running on its schedule. A configuration therefore exposes the IDs that a session needs as outputs. Given an `anthropic_beta_agent` named `assistant` and an `anthropic_beta_environment` named `dev`, the HCL is:

```hcl
output "agent_id" { value = anthropic_beta_agent.assistant.id }
output "environment_id" { value = anthropic_beta_environment.dev.id }
```